**`printf '%b'` in Bash status line scripts for Claude Code**

`printf '%b'` interprets backslash escapes, and it does so more reliably than `echo -e` across different shells. For that reason the Bash clickable-link example for Claude Code's status line, the bar at the bottom that shows a script's output, uses it to print an OSC 8 link (escape codes that make text clickable):

```bash
printf '%b' "[$MODEL] 🔗 \e]8;;${REMOTE}\a${REPO_NAME}\e]8;;\a\n"
```

Here `MODEL` is the model's display name, `REMOTE` is the repository's HTTPS URL, and `REPO_NAME` is the visible link text.